**If I run the channel audit in the vidIQ plugin for Claude, it only gives me recommendations, right? I don't want it altering anything or writing content for me.**

That's right. The vidiq-channel-audit component of the vidIQ plugin recommends evidence-led actions without generating content or changing state, so its output is analysis and advice. It audits an authorized YouTube channel over a window of 30, 60, or 90 days. Within that window it compares performance, formats, and portfolio patterns, and its recommendations rest on that evidence. The channel being audited has to be an authorized one.